The `prompts/` directory of the archived riv2025-long-horizon-coding-agent-demo holds two sets of files that `claude_code.py`, the agent session manager, loads. Project files come from `prompts/{project_name}/`. Of these, `BUILD_PLAN.md`, the full project specification, is required; `EXAMPLE_TEST.txt` (example test patterns), `DEBUGGING_GUIDE.md` (project-specific debugging tips) and `system_prompt.txt` (a project-specific system prompt) are optional. Shared files directly in `prompts/` are always loaded: the base `system_prompt.txt`, a general `DEBUGGING_GUIDE.md`, and `FRONTEND_AESTHETICS_GUIDE.md` for UI design guidance.